A wildlife charity's developer sees a control about invite domains in the results, finds no stored event for it, and asks which verdict it should get. It gets none.

The daily Security posture check on the Compliance API sets some entries aside before comparing stored Activity Feed activities with the Security posture endpoint's response. Rule S4 skips any entry whose `status` is `descriptive`, `not_applicable`, or `not_evaluated`.

Here the control is `allowed_invite_domains`. Nothing is stored for it, and the response shows `status` `descriptive` with `attestation` `null`. Because `descriptive` is on the S4 list, the control is set aside and never reaches the decision table that assigns Match, Expected, or Look into. In code, the set-aside filter runs first, and only the remaining controls are looked up in that table.